# FAQ for volunteers: the local history archive's Claude assistant

Our society built a research assistant on Claude Platform. Here is what volunteers ask most often.

**Can it read the PDFs with maps and census tables?**
PDF support lets Claude read the text, pictures, charts and tables in a PDF that we send, so it is not confined to running prose.

**How do I check an answer against the original?**
We use Citations. With that feature, Claude's answers about our documents cite the exact passages that back each claim, and you can go straight to them.

**Many of our letters are not in English. Is that a problem?**
Claude works in many languages and performs strongly in them relative to English.

**Can it produce a Word handout or slides for a talk?**
Yes, through Agent Skills, which are reusable bundles of instructions, metadata and optional scripts. Anthropic supplies pre-built ones for Word, PowerPoint, Excel and PDF files. Our cataloging conventions are in a Custom Skill that we wrote and uploaded to our workspace. You do not have to invoke a skill, since Claude uses one automatically when it is relevant.

**It declined my request, but the app showed no error. Is something broken?**
Not necessarily. Some Claude models have safety classifiers that can decline a request, and the API returns that classifier refusal as a normal response instead of an error.